# Questions and Answers: Evidence in the `crm-autopilot` Cleanup

The `crm-autopilot` skill in Anthropic's small-business plugin has a checklist for cleaning up a CRM deal, and each check names the evidence needed before Claude flags anything. Three of the checks are covered here.

**What makes a close date suspect?**
The HubSpot field `closedate` is flagged when the latest email or meeting refers to a revised timeline that conflicts with it. Example phrases are "pushing to Q3," "we'll sign by end of month," and "delayed until next quarter."

**What happens after a close date is flagged?**
The skill tells Claude to propose an updated date and to show it as current → proposed.

**How is a missing contact recognized?**
The test is the domain. Someone copied on an email, or attending a meeting, is flagged when that person's domain matches an existing deal contact's domain and the person is not associated with the deal.

**What if that person has no CRM record?**
Claude is to propose adding the person to the deal, and the contact is created in the CRM first when it does not exist yet.

**Which notes count as a hygiene problem?**
Two conditions must hold: the note or activity is older than 90 days, and it explicitly contradicts the deal's current state. A note saying "customer is lost" on a deal that remains in an open stage qualifies, and so does a note carrying an outdated contract amount.

**Is the contradictory note corrected or removed?**
It is left untouched. The skill directs Claude to add a new note clarifying the current state and never to edit or delete the old one. The checklist's wording is "Append, don't rewrite history."